**Q: How do I pull a single error out of Sentry with everything attached, like the stack trace and breadcrumbs?**

Request the event by its ID under the project it belongs to. The Sentry API reference in the sentry-api skill of Anthropic's claude-tag-plugins repository lists two project-level event endpoints:

```
GET /api/0/projects/{org}/{project}/events/
GET /api/0/projects/{org}/{project}/events/{event_id}/
```

The first is the raw event stream for the project and takes the parameter `full=true`. The second returns one event's full payload. That payload includes `entries[]`, which holds the exception, breadcrumbs, request and threads, along with `tags`, `contexts` and `sdk`. In these paths `{org}` and `{project}` are slugs, such as `acme` and `backend`, and `{event_id}` is the event's 32-hex-character ID.